**Finding out what one Claude call cost**

To price a single request to a Claude model, you need two products and a sum: the input token count times that model's input rate, plus the output token count times its output rate. Take the counts from the response instead of estimating them from your text, because models with different tokenizers can split the same text into different numbers of tokens. In the Messages API, the billed counts arrive as `input_tokens` and `output_tokens` inside the response's `usage` block.

```json
"usage": {
  "input_tokens": 780,
  "output_tokens": 41
}
```